**Is the signing algorithm locked in at the moment a person first signs in with Claude? I assumed old sessions keep the algorithm they started with.**

No, it isn't tied to the original sign-in. In signing in with Claude (a Beta Service), a token refresh follows the app's current signing algorithm setting. Suppose someone signed in while your app used the default, ES256, and you later switched the app to RS256 in the Claude Console. Once that switch takes effect, a refresh for that person returns an ID token signed with RS256, even though they signed in earlier. Your verifier should accept only the algorithm that the app is set to, except during a switch.